**Q: My GitLab job already writes a Workload Identity Federation config to `/tmp/cred.json`. How does Claude Code pick it up for Google Cloud's Agent Platform?**

Point `GOOGLE_APPLICATION_CREDENTIALS` at the file. That makes the credential configuration available to Claude Code through Application Default Credentials. The example job for Claude Code in GitLab CI/CD, which is in beta, ends its `before_script` with these commands:

```bash
export GOOGLE_APPLICATION_CREDENTIALS=/tmp/cred.json
gcloud auth login --cred-file=/tmp/cred.json
gcloud config set project "$GCP_PROJECT_ID"
```

The first line serves Claude Code. The second authenticates the gcloud CLI with the same credential configuration, and the third sets gcloud's project from `GCP_PROJECT_ID`, the CI/CD variable that holds your Google Cloud project ID.